**Tools as a stand-in for prefill**

Tool use on Claude Platform covers several jobs once done by prefill, a partial assistant message that Claude continues. For classification, a tool can have an enum field containing the valid labels. For preambles, tool calling is one way to avoid introductory text. For more complex agentic systems, tools that contain context can refresh it, exposed or encouraged by heuristics such as the number of turns. These options help on Claude 4.6 and later models and Claude Mythos Preview, which return a 400 error when the last assistant turn is prefilled.